Application Default Credentials and the gcloud CLI are the two Google Cloud pieces behind local SDK development with Claude Models on Google Cloud (Google managed). The gcloud CLI has to be installed for local development. The Anthropic SDK client uses Application Default Credentials to authenticate, and setting them up might take this command:

```bash
gcloud auth application-default login
```